Customer-owned storage means a bucket in the organization's own cloud account that receives its Sealed Safety Data: prompts, responses, and model reasoning, encrypted in Anthropic's format. Enterprise Frontier Safeguards (EFS), in beta for eligible organizations, requires it. Owning the bucket doesn't make the contents readable, because the organization's team can't read Sealed Safety Data even there. The cloud provider bills for the storage as usual, including reads, writes, and data egress.